Lucía manages Claude for one division of a larger Claude Enterprise group. She holds an Admin API key with the `read:plugins` scope and tries to view a plugin marketplace belonging to a sister division by adding that division's organization ID to the request. The response is a 404.

This is the documented behavior of Get Plugin Marketplace (`GET /v1/organizations/plugin_marketplaces/{marketplace_id}`) in the Claude API's Plugins API. Reading a different organization through the `organization_id` query parameter is reserved for one kind of key: a `read:org_audit` or `read:compliance_org_data` key created for all of a parent organization's linked organizations. Every other key, Lucía's included, may put only its own organization's ID in `organization_id`, and any other organization yields a 404. To see the sister division's marketplace, she needs someone with such a parent-wide key to make the request.